**Bedrock shop here. We summarize and replace old turns to shorten chats. Anything to worry about going from Claude Mythos 5.1 to 5.2?**

Yes, because replacing old turns is an edit to earlier messages. Claude Mythos 5.2 applies a prefix check, which fails when `system`, `tools` or earlier messages change mid-conversation and thinking blocks are then sent back. A request that fails it gets a 400 error, and on Amazon Bedrock that error is a breaking change from Claude Mythos 5.1.

Any code that changes those parts between requests should run the prefix check test against `claude-mythos-5-2` itself. Fix every `prefix_binding_mismatch` entry the test reports, and keep the conversation history append-only. An append-only history also keeps the prompt cache warm.